# Decision guide: Manual, auto mode or `bypassPermissions` in Claude Code

A permission mode sets how much Claude Code asks before it acts. Start from the situation you are in.

**You want to see each edit or command before it happens.** Use Manual mode, where most edits and commands wait for your approval. Press `Shift+Tab` during a session to cycle through the modes until you reach it, or launch in it from your shell:

```bash
claude --permission-mode manual
```

Manual is safe, and it has two costs. Past the tenth prompt or so, people begin approving without reading. Work also halts whenever you step away from the keyboard.

**You are running inside an isolated container or VM.** This is the only setting where `bypassPermissions` makes sense, because that mode skips most permission prompts and most safety checks.

**You want steady progress with a check on risky actions.** Use auto mode, which lies between those two ends and is the mode that interactive terminal and VS Code sessions start in. Claude does not pause for routine approvals. Instead, a classifier model examines actions in a fixed order before they execute. If the sandbox (the OS-level limit on filesystem and network access for Claude's shell commands) is on, it keeps confining the shell commands it wraps.

The classifier focuses on the actions you would want a person to step in and stop:

| Category | What it looks like |
|---|---|
| Piped scripts | `curl \| bash` |
| Production changes | Deploys and migrations |
| Destroyed history | Force pushes over other people's work |
| Data leaving | Sensitive data sent to external endpoints |
| Misdirected actions | Steps that seem prompted by content Claude read rather than by you |

The classifier makes judgment calls and can be wrong, so rules that must never be broken belong in deny rules or hooks.